**The life of a fallback credit token, in order**

This timeline follows one token through a Python program that calls the Claude Messages API. Fallback credit, which is in beta, cuts the cost of retrying a refusal on another model.

```python
client = anthropic.Anthropic()
messages = [{"role": "user", "content": "How do I prevent buffer overflows in C?"}]


def send(model, messages, token=None):
    return client.beta.messages.create(
        model=model,
        max_tokens=1024,
        cache_control={"type": "ephemeral"},
        messages=messages,
        fallback_credit_token=token or anthropic.omit,
        betas=["fallback-credit-2026-07-01"],
    )


response = send("claude-opus-5-5", messages)
details = response.stop_details
if details and details.type == "refusal":
    response = send("claude-opus-4-8", messages, details.fallback_credit_token)
print(response.model)
```

**Before any token exists.** The first call goes to `claude-opus-5-5` and already carries `fallback-credit-2026-07-01`. The beta is required on the original request as well as on the retry, and the shared helper guarantees that.

**The refusal.** If the response's `stop_details` has the type `refusal`, the token arrives in `stop_details.fallback_credit_token`. Some refusals come without one.

**The clock.** You now have 5 minutes. Within that window, send the same request to a permitted fallback model, which is `claude-opus-4-8` in this program.

**Redemption.** The token travels in the `fallback_credit_token` request parameter. Billing then treats the conversation as if it had been on the fallback model from the start. A token can also allow that model to finish a partial answer, which this short program does not attempt.

**The path with no token.** The expression `token or anthropic.omit` drops the parameter when the value is missing, on the first call and after a tokenless refusal alike. The retry still goes out, but it can execute server tools again and charge for them again.